**Running with no pauses at all**

Sofia, an operations analyst, repeats a reformatting job on sample data and wants Claude Cowork to finish it without stopping. "Skip all approvals" (Skip, formerly "Act without asking") does that: Claude doesn't pause to ask, and nothing checks its actions automatically. Connector tools set to "Always allow" or "Needs approval" are approved, while tools set to "Blocked" are still denied. The exception is a tool set to "Always ask." Claude is built to ask before each use of that tool even in Skip, although a scheduled task may finish without it. Skip should be used only when Sofia completely trusts every action, connector, file, and app involved in the task. If any piece is uncertain, Auto mode adds a review before most actions, and Manual mode asks her directly.